Forward compatibility with new metadata fields was Anthropic's stated reason for a breaking change to Claude Code's `--print` JSON output, which began returning nested message objects. Three additions shipped with that change: a `--debug` mode, an environment variable named `CLAUDE_CODE_API_KEY_HELPER_TTL_MS`, and the setting `settings.cleanupPeriodDays`. All of these arrived in version 0.2.117.